The Xsolla AI Toolkit is a plugin listed in the Claude marketplace on claude.com. Its listing describes it as an Xsolla agent skills toolkit that offers guided, end-to-end workflows in seven areas: merchant setup, catalog design, Login/NewID, Pay Station, webhooks, storefront build and shop branding. Login, also called NewID, is Xsolla's player identity layer. According to the listing, the toolkit calls Xsolla REST APIs directly.